**Why an MCP server compares headers with the body**

A gateway may act on headers while the Model Context Protocol (MCP) server executes what the JSON-RPC body says. A hostile client could exploit that gap: fake a tenant identifier to get past rate limits, disguise an operation to dodge security policies, or steer traffic to a less-secured region while running work meant for a high-security one. Checking that header and body agree is therefore a MUST for servers under SEP-2243 (Streamable HTTP transport, created 2026-02-04). For example, `Mcp-Name: foo` with `"params": {"name": "bar"}` is rejected with 400 and error code `-32001`. The threat is called header spoofing.